**A blended rating exists nowhere**

A 4.3 on Google and a 4.0 on Yelp come from different groups of reviewers. Combining them into a line like "Your overall rating is 4.2 across 45 reviews" produces a figure found on neither platform, one that an owner might quote to a customer or put on a truck. For that reason Anthropic's Small Business plugin, through its review-reputation skill, instructs Claude to keep the ratings separate and list each platform with its own review count.